**No approval step before a safe call: which Managed Agents policy does this?**

Some tool calls in Claude Managed Agents are evaluated by the server and then execute without the client ever being consulted, so nobody reviews them in advance. This happens when the server determines that the call is safe, and the result matches the `always_allow` policy, where tools execute automatically. A custom tool is the one exception: since your application runs it, the call still reaches you, carrying the mark `allow`. This is the "runs" outcome of the `auto` permission policy.